**I saw something about "linked billing" for the Claude API. What is it, and is it out yet?**

Anthropic announced on November 17, 2026 that linked billing is available in beta. It lets a product built on the Claude API bill a customer's usage to that customer's own Claude Platform organization, with no API key for the customer to paste. Two conditions must hold. Both organizations, the customer's and the product's, have to pay Anthropic directly, and the customer's admin has to approve the link. When those are met, the product can send requests whose cost lands on the customer's organization instead of its own.